Ravi, a freelance developer, wants to hear live discussion about the redesigned Model Context Protocol (MCP) inspection tool. He has client calls most days, so he needs the exact slot, a way to preview the topics and a fallback for the weeks he misses.

The MCP Inspector V2 Working Group (WG) holds a 60-minute Working Session weekly on Wednesdays at 11:00 America/New_York, for technical discussion and proposal review. The meetings take place at meet.modelcontextprotocol.io/tag/inspector-v2-wg. Agendas are posted at least 7 days in advance, which lets Ravi judge whether a session is worth moving a client call. For a missed week, he can read the notes in the "Meeting Notes — Inspector V2 WG" discussion category. That category is in the `modelcontextprotocol/modelcontextprotocol` repository, not in `modelcontextprotocol/inspector`.